A developer at a furniture retailer is building a support bot that needs the full product manual on every request. Each customer question is short, but the manual is long, and sending it again and again makes the bot slow and expensive. She wants a way to hand over the manual once and keep pointing back to it.

Prompt caching, a feature of Anthropic's Claude Platform, fits this pattern. It lets developers cache frequently used context between API calls, which reduces cost and latency for long prompts. Anthropic describes it as effective when a developer wants to send a large amount of prompt context once and then refer to that information repeatedly in later requests. In her case the manual is the context to cache, and each new customer question is a later request that draws on it.